The Access Transparency feed, which delivers events through the Compliance API Activity Feed, is the per-access record for an organization that also uses customer-managed encryption keys (CMEK). Each human view of covered content by an Anthropic employee is recorded there. The organization's cloud key management service (KMS) log has a different job: it independently confirms key usage patterns, and it does not necessarily hold one entry per read.